**Build or adopt? Settling a team argument about drivers**

*One engineer wants a homegrown driver for control, another wants a provider's. We're using the SDK browser toolset. Who's right as a default?*

The second engineer, at least for the starting point. With the browser and computer toolsets (beta, in Anthropic's Python and TypeScript SDKs), begin with a driver published by a provider. The driver is what operates the browser or desktop, and a provider's version gets an agent running in a few lines of code. A custom driver is the advanced case, meant for when no provider's driver fits your needs. If you reach that point, write one with a browser automation library such as Playwright. So try the providers first, and let a real mismatch justify the custom build.